A newsletter platform has an agent that prepares campaigns, with an editor's approval required on the step that publishes a draft. The team always treated that prompt as a pause button, assuming that nothing else happened until the editor responded. After a recent change, the agent went on updating mailing lists while the prompt sat unanswered.

The change was turning on async tools in Claude Managed Agents (beta, header `managed-agents-2026-04-01`), which let an agent keep working while tool calls are open. A call that waits on the client doesn't stop the agent's other work, and an approval holds only that one call.

The publish call arrives with `evaluated_permission` equal to `ask` and waits for a `user.tool_confirmation` event. During the wait, the client keeps reading the stream. Any design that relied on this approval to hold back other actions needs a review before async tools go on.